Automated scheduling, access to transcripts and meeting recaps are the three features that one Claude marketplace listing puts forward as ways to streamline meeting management. The listing that makes this claim belongs to a plugin offering AI-powered workflows for meetings held on Webex, and that plugin is Webex Meetings, found at claude.com/marketplace/plugins/webex-meetings.